An engineer maintains a Rust command-line tool that reviews database migration scripts with Claude. He wants to control how hard the model works on the trickier scripts, and so far he has been adding "try really hard" to the prompt.

The Claude API has an effort level for this. In the beta Rust SDK, effort is part of the output config: he builds an `OutputConfig`, sets an `EffortLevel` on it, and passes it to the `output_config` setter of the request params. `OutputConfig` and `EffortLevel` are both imported from `anthropic::types::messages`. The settings that are accepted depend on the model.

```rust
use anthropic::types::messages::{
    EffortLevel, MessageCreateParams, MessageParam, OutputConfig,
};

let client = anthropic::Client::from_env()?;
let params = MessageCreateParams::new(
    "claude-opus-5-6",
    [MessageParam::user("Review this migration: ALTER TABLE orders DROP COLUMN note;")],
    16000,
)
.output_config(OutputConfig::new().effort(EffortLevel::High));
let message = client.messages().create(params).await?;
```